**Q: Say my agent is in the middle of running tools and the user types something new. I've been assuming the Claude Agent SDK hands that to Claude instantly. What actually happens?**

It isn't instant. In a streaming input session, one that stays open so your application can send several messages, a message sent during tool calls reaches Claude after those tool calls finish. Claude then answers the new message and the earlier one together in a single response.

There is a second case: if the turn ends first, Claude starts a new turn for the message. Your application therefore shouldn't count on one response per message when users type while Claude is working. To get each message answered in its own response, wait for the previous response's result message before sending the next one.